**Repairing a thread from your own records**

A genealogy assistant runs on a message thread and searches slow parish archives. The developer forgot the wait tool when creating the thread, and the first delayed record triggers `a request with a running or late result needs an entry for the wait tool`. Slipping the tool into the next turn seems like the obvious patch.

That patch isn't available, because a continue request on a message thread can't send `tools`. The route that works is a replay: take the app's own copy of the conversation, declare the wait tool, and send everything in a new create request to the Messages API. Async tool fixes that rewrite past messages, such as turning async calls into ordinary calls or renaming a custom `wait` tool, are handled the same way on a thread: edit your copy, then replay it.